At the `xhigh` and `max` effort levels, finishing a task may not end a Claude Sonnet 5.5 session. The model is especially thorough there and can launch its own rounds of review and verification, sometimes using subagents if your harness provides them. It can also fix related problems it noticed while working. All of this uses more time and tokens. The behavior is rare at `high` effort or below, which is where routine work should run.